Felix is building an internal admin screen for a university research lab, with Next and Previous buttons over the lab's Claude API keys. He went looking for a page-number parameter to wire the buttons to.

The List API Keys endpoint of the Claude API, `GET /v1/organizations/api_keys`, uses cursor pagination instead. A cursor is the ID of an object that marks a position in the list. The optional query parameter `after_id` takes an object ID and returns the page of results immediately after that object. Its counterpart, `before_id`, returns the page immediately before the object.

Felix's Next button therefore sends `after_id`, and his Previous button sends `before_id`:

```bash
curl "https://api.anthropic.com/v1/organizations/api_keys?after_id=apikey_01BcDeFgHjKmNpQrStUvWxYz" \
    -H 'anthropic-version: 2026-10-21' \
    -H "Authorization: Bearer $ANTHROPIC_API_KEY"
```

Each response supplies `last_id` and `first_id`, the values to use for those two cursors.